**I know a Claude Code plugin's name but not what goes after the `@`. How do I find it?**

The part after the `@` is the marketplace, the catalog that lists the plugin. Two steps inside a running Claude Code session help you identify it. First, see which marketplaces you have:

```text
/plugin marketplace list
```

Second, type `/plugin` to open the plugin panel and browse the **Discover** tab for the plugin's name. With both parts in hand, run `/plugin install <name>@<marketplace>`. Including the marketplace is worthwhile, because Claude Code then refreshes that catalog before looking the plugin up.